Before forwarding a chatbot's summary to her team, research associate Amara wants to check how old each cited article is and open the original. At the moment her developer prints raw database records, which are tiring to read.

The Claude Cookbook's Claude and MongoDB RAG tutorial (March 6, 2024), where retrieved articles serve as context for Claude's answer, formats each article as one labeled line. Its Python function `handle_user_query` loops over the vector search results:

```python
for result in get_knowledge:
    search_result += (
        f"Title: {result.get('title', 'N/A')}, "
        f"Company Name: {result.get('companyName', 'N/A')}, "
        f"Company URL: {result.get('companyUrl', 'N/A')}, "
        f"Date Published: {result.get('published_at', 'N/A')}, "
        f"Article URL: {result.get('url', 'N/A')}, "
        f"Description: {result.get('description', 'N/A')}, \n"
    )
```

Each printed entry lists Title, Company Name, Company URL, Date Published, Article URL and Description, and a newline ends the entry. A missing field appears as `N/A`. Amara reads Date Published for age and follows Article URL to the story.